**New Claude user here. Would I ever find out if a government asked Anthropic for my data?**

In the ordinary case, yes. Anthropic's policy is to give users notice when a government requests their data.

There are exceptions you should know about. Anthropic does not provide notice if it believes it is legally prohibited from doing so. Other rare exceptions can apply as well, and these include situations where a child is at risk of harm and cases of emergency. Those two are named as examples of the rare exceptions, so they are not necessarily the complete list. When there is no legal prohibition and no rare exception, Anthropic tells the user that their data was requested.